Monthly recaps in Claude, the usage summaries available on Free, Pro, Max, and Ultra plans, stay stored after the period they describe has passed. The Reflect page in Settings doesn't display saved recaps from earlier months, but your Claude data export does include them. An older recap is missing from the export if you deleted it or if a newer recap for the same months replaced it, and normally also if a chat, session, or task that it used was deleted.